Standard API handling marks the limit of Anthropic's retention of page content when Claude browses through your application's browser. Anthropic doesn't run the browser actions either, because the tool involved is client-side. That tool is the Claude Platform browser use tool (`browser_toolset_20260801`). It is eligible for zero data retention (ZDR), subject to the restrictions that apply to Covered Models.